**What's actually inside Smooth UX? One skill or several?**

One. Under "What's included," the Smooth UX plugin by Thinh Le in the Claude marketplace lists a single skill called `smooth-ux`. The skill's description states its aim as "Make a web app feel responsive and alive" and then spells out the behaviors. Each click gets an answer through pressed, busy and done states. Actions whose outcome is predictable update optimistically, meaning the screen changes right away, and they revert on failure. When data is slow to arrive, the app shows content-shaped skeletons, placeholders shaped like the content they stand in for. Note that the description applies optimistic updates to predictable actions specifically.